Librarians using a reading-list builder get three titles when they asked for twenty. The app's logic is "the first time the agent goes quiet, show the result," and the agent goes quiet well before it is done.

A Claude Managed Agents session can emit `session.status_idle` transiently. It happens, for example, between parallel tool executions, while the session waits for a `user.tool_confirmation` (the client's allow or deny decision on a tool call), or while it awaits a `user.custom_tool_result` (the output of a tool that the client runs).

The event's `stop_reason` settles whether to leave. With the TypeScript SDK, the exit checks inside the stream loop are:

```ts
if (event.type === 'session.status_terminated') break
if (
  event.type === 'session.status_idle' &&
  event.stop_reason.type !== 'requires_action'
) break
```

When the type is `requires_action`, the app sends whatever the agent is waiting for and keeps reading.